Months after you launch a product on the Claude API, the details of a customer who uses Claude through it might change. At another point, Anthropic might restrict or ban the profile of one of those end customers. Neither event is covered by the initial work of creating profiles and sending their IDs on requests. Both belong to the ongoing task of managing user profiles.